Once Claude has decided which labels suit a newly opened issue, it needs a way to attach them. In the Issue Auto-Triage and Labeling example of the Claude Code Action solutions guide, the issue number comes automatically from the workflow event, so only the labels are supplied, one `--add-label` option per label. The script that does this is `edit-issue-labels.sh`, called from the repository's `scripts` folder.

```text
Based on your analysis, add the appropriate labels using:
`./scripts/edit-issue-labels.sh --add-label "label1" --add-label "label2"`
(the issue number is read automatically from the workflow event)
```